The Wispr Flow integration in the Claude marketplace, once connected, lets Claude work directly with what a user captures in Wispr Flow. Five kinds of material are named on its listing: recorded meetings, transcripts, scratchpad notes, calendar events and action items. The listing says that using them requires no copy-pasting and no switching tabs, and that the user can simply ask Claude.